**Can I paste a permission rule into a hook matcher?**

*I copied `Bash(npm run *)` from my Claude Code permissions into a hook's `matcher` field. Same syntax everywhere, right?*

Not for matchers. A hook's `matcher` field uses bare tool names, such as `Bash`, `Edit` or `WebFetch`, rather than the parenthesized `ToolName(specifier)` format. For a hook on the Bash tool, the matcher value is simply:

```
Bash
```

The parenthesized form belongs to permission rules: `permissions.allow` and `permissions.deny` in settings, the `/permissions` interface, the `--allowedTools` and `--disallowedTools` CLI flags, the Agent SDK's `allowedTools` and `disallowedTools` options, and a skill's `allowed-tools` frontmatter. The tool names themselves are the same exact strings in both systems, but the specifier in parentheses stays out of the matcher.